One codebase, six clouds: a field-service scheduling vendor ships the same Claude agent to every customer environment and wants a single mechanism for changing available tools as a job progresses.

By-reference tool changes, beta `mid-conversation-tool-changes-2026-07-01`, have the wider documented reach. They cover the Claude API, Claude Platform on AWS, Claude Models on Google Cloud (Anthropic managed), Microsoft Foundry, Claude in Amazon Bedrock (`bedrock-mantle`) and Google Cloud Vertex AI.

The alternative, defining a tool inside a message under beta `inline-tools-2026-09-15`, is documented for only the first four. The Bedrock and Vertex AI customers tip the choice toward the by-reference beta. Note that Claude Models on Google Cloud (Anthropic managed) and Google Cloud Vertex AI are separate entries: the former is documented for both betas, the latter only for by-reference changes.